**While debugging my Go worker for self-hosted Claude Managed Agents, I started printing whole work items to the log. Any problem with that?**

Yes, stop logging them whole. A work item that your worker claims can carry a per-session credential, named `Secret` in Go and C# and `secret` elsewhere, and it must never be logged. The worker uses this credential in place of the environment service key (`ANTHROPIC_ENVIRONMENT_KEY`).

Two more handling rules apply in Managed Agents (beta). Pass the `Secret` only into the sandbox that serves that particular session, and keep it out of images and shared volumes.

Don't discard the value, though. Sessions that use memory stores need it, because the memory store endpoints reject the environment service key.